Priya, a backend developer at a logistics company, opened a pull request and waited for GitHub to tell her whose sign-off she still needed. Her team's other pull requests showed that information, but hers showed no status line, no comment and no error.

The feature she was waiting on is Claude Approvals, a check on GitHub pull requests that reports who still has to approve. Its failure can be silent: when Claude Approvals can't run, it can post nothing at all, so an empty page is itself a symptom to investigate.

Priya should begin with causes she can check herself, such as a draft pull request or a policy file that isn't at `.claude/approvals.yml` on the default branch. If those are fine, she can ask an Owner or Claude Ship admin to check the Claude organization, and ask a GitHub organization or enterprise owner whether an IP allow list applies.